**Three things a team can customize in the Legal Productivity Plugin, compared**

Anthropic's Legal Productivity Plugin, found in the anthropics/knowledge-work-plugins repository, lets an in-house legal team adapt its playbook, its response templates and its risk framework. Each governs a different kind of work.

The **playbook** governs contract review, and the plugin's README describes it as the heart of that system. It is written in `legal.local.md` and records three kinds of entry: the terms the team prefers (standard positions), what it can accept without escalating (acceptable ranges), and the terms that must go to senior review or outside counsel (escalation triggers).

**Response templates** govern replies to common inquiries. They support variable substitution, in which values are filled into a template. They also carry built-in escalation triggers, which apply to situations where a templated response should not be used. Escalation therefore means something different here: a playbook trigger concerns a contract term, while a template trigger concerns a situation. The `canned-responses` skill covers this area, with template management, response categories and escalation triggers.

The **risk framework** governs how risk is classified. A team customizes the risk assessment matrix so that it matches the organization's risk appetite and classification scheme. The related skill, `legal-risk-assessment`, covers a risk severity framework, classification levels and escalation criteria.

A further skill, `meeting-briefing`, has no matching entry among these three customization areas. Its subjects are meeting prep methodology, context gathering and action item tracking.

For teams outside the United States, changing the playbook is mandatory. The default examples reflect U.S. legal positions and jurisdictions (Delaware, New York, California), and the README says that teams under other legal systems, such as the EU, UK, Netherlands or Australia, must customize the playbook before relying on the plugin's analysis. The plugin does not provide legal advice.